Seven days is how long Claude Code remembers a local (stdio) MCP server that ignored the newer protocol check; one slow connect triggers this, and later connections use the older way and skip the wait. The improvement came in version 2.1.292, which made protocol version 2026-07-28 the negotiated default for these servers on all installs, Bedrock, Vertex and Foundry among them. Opting out takes the setting `MCP_PROTOCOL_NEGOTIATION=legacy`.